FIS, which says it "sits at the center of how money moves for thousands of financial institutions worldwide," said it chose Anthropic when it began to build AI agents and needed a provider it could trust. According to FIS, the two companies are building an agent that compresses AML (anti-money laundering) investigations from days to minutes. FIS said agents for credit decisioning, fraud prevention and deposit retention would follow, and that its clients won't need to build this infrastructure themselves.